Making `.git/index` a symlink, or doing so for an entry under `.git/objects`, can trigger an error in Claude Code, because git could end up writing through the link. When you created the link, the remedy is to put a real copy of the file it points to in its place. The Claude Code message that calls for this change contains the words `git could write through a symbolic link in it`.